Ravi, a network administrator, is asked why Anthropic trace deliveries to the company's collector are failing with a complaint about the address. He checks the hostname, finds no typo, and is puzzled.

The message has two possible meanings. In Anthropic's Terraform provider, the `anthropic_telemetry_destination` data source reports the most recent failed delivery to an OpenTelemetry destination in `delivery_health.traces.last_error`. The message is `invalid address` both for a hostname that doesn't exist and for an address that isn't publicly routable. With the spelling ruled out, Ravi should check that the hostname actually exists and that its address is publicly routable.

Other example messages he might meet are `temporary DNS failure`, `TLS failure`, `timeout`, `connection failure`, `HTTP error (status 503)` and `redirect (status 301)`.